**Reviewing a Python status-sync function for Enterprise Frontier Safeguards customers**

A platform that serves customers with Enterprise Frontier Safeguards (EFS) submitted this function. It runs only from the `user_profile.program_status_updated` webhook. The helpers are the platform's own code.

```python
def on_status_event(profile_id):  # value of data.user_profile_id
    profile = load_profile(profile_id)
    efs = profile.programs.efs
    if efs is None or efs.status == "rejected":
        move_traffic_off_efs(profile_id)
```

*Keep:* The function fetches the user profile named in `data.user_profile_id` and acts on what it reads there. That is correct, since `programs.efs` may already hold a later status than the event.

*Change 1:* `load_profile` raises on a 404 error. Here a 404 means the user profile was deleted, so give it its own branch.

*Change 2:* Nothing calls this logic on a timer. Some status changes produce no event, so a scheduled job must still retrieve every customer's profile and read `programs.efs`. The webhook only makes a check happen earlier.

*Change 3:* `None` and `rejected` are merged, but they call for different handling. Moving traffic off EFS is the response to `rejected`. A `None` value is normal once the platform has removed the customer's eligibility mark. When the mark was left in place, `None` calls for the troubleshooting procedure titled "A customer has no status".

*Change 4:* Feature state is ignored. If an EFS feature the platform depends on reads `inactive` and the platform never removed the mark, someone should contact the Anthropic account team.

*Change 5:* Customers who receive zero data retention (ZDR) instead of EFS need a separate path. For them, the rules for stopping ZDR replace the responses to both `rejected` and `inactive`.